**Q: My Enterprise Admin API key already has `write:members`. I assumed that covers renaming a group and moving people out of it. Does it?**

No. Groups have their own pair of scopes within Admin API user management. Renaming a group requires `write:rbac_groups`, which also lets the key create groups, delete them, and add or remove group members. To look at which groups exist and who belongs to them, the key needs `read:rbac_groups`. The write scope doesn't include read endpoints, so select both if your tool checks membership before changing it. `write:members` is for other work: member role changes, removing members, signing members out everywhere (in beta), and creating or withdrawing invites.